An error tells the maintainer of a bike-rental support agent to "enable thinking", and she isn't sure which setting is meant. Her agent runs Claude Sonnet 5.5 with `"between_tools"` at `max` effort, so the phrase "thinking is disabled" also puzzles her.

Both phrases have fixed meanings in the Claude API's effort errors, which are 400 `invalid_request_error` responses. "Thinking is disabled" covers `"between_tools"` just as it covers `"disabled"`, so her request counts as having thinking off. "Enable thinking" refers to adaptive thinking. A request gets it by leaving out the `thinking` field or by sending:

```json
{"type": "adaptive"}
```

If she prefers to keep `{"type": "between_tools"}`, she can lower `output_config.effort` to `high` instead, since Claude Sonnet 5.5 takes that type only at `high` effort or lower.